A Claude Code cloud session, which runs in a cloud VM rather than on your machine, continues after you close your laptop but doesn't run indefinitely. After a period of inactivity it stops, and the VM is reclaimed. You can reopen the session, and doing so brings back your conversation history. Background work that hadn't finished when the session stopped doesn't come back. A long test run still in progress at that moment, for example, is gone.